Customer reviews feed both sides of a competitor assessment on a one-page sales reference. What reviewers like goes beside the areas where the rival genuinely competes well and the features or capabilities where it is ahead. Complaints that recur consistently in reviews go beside technical limitations, gaps in what the rival offers and areas of reported dissatisfaction. The competitive-brief skill in Anthropic's marketing plugin places these lists in its battlecard as Strengths, tagged "Be Honest," and Weaknesses.